Which setup step may a team leave out, and what does including it cost? Including it disables some features, cannot be reversed, and can permanently enable Access Transparency, the record of Anthropic personnel access to covered data. Organization access and customer-owned storage are both required for the Enterprise Frontier Safeguards beta on Claude Platform on AWS. The sole optional step is attaching a customer-managed key.